`model`, or any other dimension added beside a project or project tag grouping, leaves one supported bucket setting in the Usage and Cost Analytics API (beta header `analytics-usage-cost-2026-08-24`): `time_bucket_width` of `1d` or not set. The range can span at most 3 days, and `group_by[]` can hold up to 5 project tags.

```
group_by[]=tags.claude_project[cost_code]
group_by[]=model
```

With this grouping, `1h` and `1m` are not supported. The dimensions `cost_type` and `token_type` don't trigger the restriction.